Creating a slide deck in Claude is covered by three tool names in one marketplace plugin: `deck_create_presentation`, `deck_create_presentation_v2` and `deck_create_blank_presentation`. For changing a deck, the tool is `deck_update_presentation`. Alongside these sit `deck_answer_questions`, `deck_approve_plan` and `deck_get_task_status`. All seven tools belong to Brightdeck, also called A.I. Slides by Brightdeck, a Claude marketplace plugin that produces PowerPoint-compatible presentations.